A Terraform configuration can read either the newest version of a Claude Managed Agents agent or one particular version. Getting the most recent one takes no extra setting. Choosing a specific one means supplying a number of 1 or higher, and the place for that number is the optional `version` argument on the Anthropic provider's `anthropic_beta_agent` data source.

```hcl
data "anthropic_beta_agent" "latest" {
  agent_id = var.agent_id
}

data "anthropic_beta_agent" "pinned" {
  agent_id = var.agent_id
  version  = 2
}
```